**Writing a smoke test for our AWS federation to the Claude API. What should it assert on? And is `expires_in` a timestamp?**

Assert on two fields in the response from `https://api.anthropic.com/v1/oauth/token`, the endpoint where Workload Identity Federation exchanges your workload's identity token. The first is `access_token`, whose value starts with `sk-ant-oat01-` after a successful exchange. The second is `expires_in`, which is a value in seconds, not a date.

Both AWS paths return those same fields, whether the workload sent a token from the STS `GetWebIdentityToken` API or an EKS projected service-account token. A failed exchange can instead come back as a `401` `authentication_error` with the message `Authentication failed`.